Scheduled tasks in Cowork turn a one-time build into a recurring one, according to Anthropic's page for the "Cowork for Nonprofits" webinar. The page gives three nonprofit examples that, once scheduled, "assemble themselves": board packets, funder updates and monthly reports. Cowork is described there as Claude that a user can hand off work to, and scheduling is one of the topics the webinar teaches.